**Tunnel OAuth configuration: client options**

**Tunnel OAuth configuration** is a connector setting in Claude Enterprise that holds OAuth endpoint URLs for an MCP server reached through an MCP tunnel. It is used with one of two kinds of client: dynamic client registration, or your own OAuth client, which you register with the authorization server yourself. At the moment an Owner turns the setting on, the connector form selects **Your own OAuth client**.